**Q: As an admin, I turned `mcpWriteToolsAlwaysAllowEnabled` off to end all saved approvals on SSH hosts. Some read-only tools still run without a prompt. Is that a bug?**

On newer versions, that's expected. In Claude Desktop on 3P, setting either `mcpPersistentAlwaysAllowEnabled` or `mcpWriteToolsAlwaysAllowEnabled` to `false` means the app neither keeps nor uses saved **Always allow** approvals for managed MCP server tools in Code sessions on SSH hosts. However, in Claude Desktop 20.12914.0 or later, `mcpWriteToolsAlwaysAllowEnabled` no longer affects tools that the server marks as read-only.

To end these saved SSH approvals for all tools, read-only ones included, set `mcpPersistentAlwaysAllowEnabled` to `false`.